Asynchronous work on the Claude API that tolerates a wait, or that gains from staying outside your normal capacity, fits the Batch service tier best. Everyday use, whether you are piloting an idea or scaling it up, belongs to Standard, the tier that applies by default. An organization with an existing capacity commitment has one more option, Priority Tier. Anthropic offers these three so that developers can trade off availability, performance and cost predictability, and it now marks service tiers as legacy.